**Per-message effort is not carried across a `compaction` block**

Per-message effort is an effort level that a mid-conversation `role: "system"` message sets in the Claude Messages API. When on-demand compaction (beta `compact-2026-09-04`, select models) replaces that message with a `compaction` block, the level is lost. Effort for the following turns is then decided like this:

1. If the request sets top-level `output_config.effort`, turns run at that level.
2. If it doesn't, turns run at the model's default.

This lasts until a later message sets a level again.